**Why a Managed Agents session cannot be the first call**

Starting a Claude Managed Agents session means pointing at an agent, and that agent has to exist beforehand. The `agent` parameter of the Ruby call `client.beta.sessions.create` takes a reference to it:

```ruby
session = client.beta.sessions.create(
  agent: agent.id,
  environment_id: environment.id
)
```

For `agent.id` to be available here, an earlier step must have produced the agent, just as `environment.id` comes from an environment created beforehand. When provisioning from Ruby code, that earlier step is `client.beta.agents.create()`.